Jack Stettner, CTO of Ambral, described a three-phase Claude Code workflow in November 2025. In research, Opus 4.1 produced a long research document, with a series of subagents investigating multiple areas of the codebase in parallel. In planning, Opus 4.1 created a Markdown plan with discrete phases, which he revised by chatting with Opus or editing the file by hand. In implementation, Sonnet 4.5 carried out each phase. "I think the most important thing is doing research before you plan," Stettner said.